Market Researcher is a plugin listed in the Claude marketplace on claude.com. It starts from a sector or a theme and produces four things: an industry overview, a competitive landscape, peer comps (comparisons against comparable companies) and an ideas shortlist. Its listing summarizes the plugin in one line: "Sector or theme to industry overview, competitive landscape, peer comps, and ideas shortlist".